**Worked example: the Hard rule during a one-line fix**

A Python application runs Claude Haiku 4.5 (`claude-haiku-4-5-20251001`) as the executor of a coding agent and gives it the advisor tool, a beta Messages API feature (header `advisor-tool-2026-03-01`) through which it can consult a stronger model:

```python
tools = [
    {
        "type": "advisor_20260301",
        "name": "advisor",
        "model": "claude-opus-5-6",
    },
]
```

The agent also has its own file and bash tools. Its system prompt uses Anthropic's alternative Haiku block, which folds the standard timing and advice guidance into one text and appends a design-consult paragraph and a "Hard rule". A user asks for a wrong constant to be corrected. An executor following the prompt proceeds like this:

1. It runs `grep` to locate the constant and `cat` to read the file. Neither needs a prior consult, because `ls`, `cat`, `grep` and `find` count as read-only orientation.
2. It calls the advisor with no arguments. The call has no parameters, and the task, each tool call and each result so far are forwarded automatically.
3. It calls `edit_file`. The rule is met, since an advisor call came first, in the same turn or an earlier one.

Going straight from step 1 to step 3 would break the rule even though only one line changes. The rule marks a point in the task and does not ask the executor to rate difficulty. It covers whichever comes first among `write_file`, `edit_file` and a state-changing bash call.

An internal coding benchmark showed a gain of roughly 7.5 percentage points in Haiku pass rates over the built-in default for a close variant of this block, measured before the read-only exemption used in step 1 existed.